The first host in a multi-host Docker Compose deployment of a Claude Enterprise MCP tunnel is the only one that renews the server certificate. It does so on the daily schedule created at setup, for installs that use a setup token or your own certificate authority (CA). Hosts that you added later never renew on their own, so every new certificate has to be copied to them. Check the expiry date on each host.